Campers at a chain of lakeside campgrounds ask a Claude-powered help widget about quiet hours, fire rules and boat launches. A list of IDs would be useless here, since people need explanations. The developer's current safeguard is skimming yesterday's transcripts for answers that drifted away from the campground handbook, which catches problems after campers have read them.

For a non-promptable offering on Claude Platform, one with limits enforced by the product, the guardrail for sentence replies is to use sources the builder controls. Claude answers only from the company's own content, in this case the handbook. The app then uses citations, a Claude API feature, to check each reply against that content before displaying it. The order matters: the check happens first and the display follows. Citations can't be combined with structured outputs in one request, so these requests use citations alone.